**Q: Hi! I'm new to all this and trying to understand the 5.5 models. Does Haiku 5.5 stop learning about the world earlier than Sonnet 5.5 or Opus 5.5 do?**

No, all three stop at the same month. Claude Haiku 5.5, Claude Sonnet 5.5 and Claude Opus 5.5 were each trained on data up until June 2026. The term for this date is the knowledge cutoff: every Claude model has one, and it marks where the model's training data ends. Whichever of the three 5.5 models you use, it may not be aware of events or information from after June 2026, and if you ask it about something more recent, its information may not be accurate.